Eight tools make up the toolset of an inbox and meeting-notes plugin in the Claude marketplace. Three start with "get": `get_recording`, `get_meeting` and `get_transcript`. Two start with "search": `search_context` and `search_meetings`. The remaining three are `find_recordings`, `draft_email` and `resolve_person`. The plugin that supplies all eight to Claude is Fyxer.